`anthropic_beta_telemetry_destinations` is a data source in the Anthropic Terraform provider, which manages an Anthropic organization and its Claude Managed Agents resources as code. The data source lists telemetry destinations and returns them in `items`, a read-only list of attributes. The provider is in public beta, so breaking changes may require configuration updates. Its only official source address is `anthropics/anthropic`:

```hcl
source = "anthropics/anthropic"
```